**I'm preparing a briefing for our CFO. Am I right that Anthropic wants retail leaders to judge AI returns on things like conversion and inventory, not just cost savings?**

Yes. Anthropic's Enterprise AI Transformation Guide for Retail says executive leadership, a group that includes the Chief Financial Officer, should assess the return on investment (ROI) of AI in retail-specific terms. It names four: conversion rates, customer lifetime value, inventory efficiency and operational cost reduction. Cost reduction is therefore on the list, but it sits alongside three other measures. The guide treats this kind of assessment as one part of the strategic decision-making that executives' AI training should focus on.